**Q: Our dashboard counts every Claude span that isn't `OK` as a failure. The failure rate jumps whenever our app interrupts a run. Are interrupted steps really errors?**

They aren't. OpenTelemetry spans from the Claude API and the Anthropic SDK have three possible statuses:

- **`OK`:** the step completed.
- **`ERROR`:** the step failed.
- **Unset:** the step stopped without completing or failing.

A step that stops because the application sent a `user.interrupt` event is an example of the third case, so its span's status is unset. A rule of "anything other than `OK`" mixes those stopped steps in with real failures. Count spans whose status is `ERROR` to measure failures, and track spans with unset status separately if you want to see how often steps stop early.